An aquarium's developer is asked to turn Claude off in the Slack defaults, Claude Tag's **Slack** page in claude.ai. The interface refuses, so she looks for a way to script the change and finds none.

Some changes that Claude Tag read-only mode refuses aren't available through the Claude Tag API either, whether the mode is on or off. A refused setting change on the Slack defaults, such as changing `enabled`, is one. Disconnecting a workspace or Enterprise Grid and attaching a Bundle to a group direct message are two more examples. An organization owner must turn read-only mode off first, and the change can then be made by hand. While the mode is off, people can replace any setting or Bundle attachment. The API is in beta, for Claude Enterprise organizations only.